A car dealership's service-desk assistant keeps vehicle notes between conversations. When a requested note is missing, the developer would like the response to mention the shop's convention of one file per stock number, and wonders whether extra wording will break something.

It is allowed. For the Claude memory tool, where the application runs file operations and answers in a `tool_result` block, the documented behaviors and return strings are recommendations. Claude reads whatever text the result contains. The recommended `view` error is:

```text
The path {path} does not exist. Please provide a valid path.
```

The dealership can append its naming hint or phrase the message another way. That freedom covers wording only. The client-side implementation still has to handle each memory command, and it must reject paths outside `/memories`.